Scripts and set sketches for a regional theater's production assistant used to live in a folder on the single machine that hosts it. Over the weekend, the volunteer developer switched storage to a cloud bucket. Now files from last season produce a `500` error, even though the folder is intact on disk.

This is the expected behavior of the Files API, in preview on self-hosted Claude Managed Agents servers. The server keeps file contents in a file store: a bucket, or a directory for servers on one host. Files stay in their first store, and those in an earlier directory return `500` until the server is changed back to that directory.

To use last season's files again, the developer keeps the folder and sets it as the store once more. Earlier buckets behave differently, since the server can still read one that it has access to.